Last month a pricing analyst at an online store built a reusable extractor for a competitor's product pages. Today a colleague asks about just one product on that site, and the analyst wonders whether the earlier work helps with a one-off lookup or has to be connected by hand.

In the Nimble plugin for Claude, no manual step is needed. Agents built with the Agent Builder skill, which creates reusable extraction agents, automatically become available to the Web Expert skill, which handles one-off fetches and real-time lookups. The extractor from last month is therefore already within reach when he asks Claude about the single product. Nimble's listing describes this as a feedback loop between ad-hoc extraction and repeatable pipelines.